Across 1,000+ endpoints that span third-party risk, vendor portfolios, threat intelligence, alerts, findings, and security ratings, Claude locates the right operation for a request made in plain language, as Bitsight's Claude marketplace listing describes it. The plain-language request replaces hand-written API calls or a custom-built integration. What makes this possible is the Bitsight MCP server, the connection between Claude, an organization's own Bitsight data, and the complete Bitsight API.